Exact role ARN matching is the recommended default for a Claude federation rule, the Workload Identity Federation (WIF) resource that maps AWS STS tokens to an Anthropic service account. The rule should be as specific as the workload allows, so `subject_prefix` normally names one role:

```json
"subject_prefix": "arn:aws:iam::123456789012:role/inference-worker"
```

A broadened value maps multiple IAM roles to the same service account and is appropriate only when that sharing is intended:

```json
"subject_prefix": "arn:aws:iam::123456789012:role/*"
```